`workspaces` is a read-only attribute of the `anthropic_telemetry_destination` data source in the Anthropic Terraform provider. It says which of the organization's workspaces an OpenTelemetry destination covers. Three read-only attributes are nested inside it: `all`, `exclude` and `include`. The data source's schema lists no fields under any of these three.